**Q: As I understand it, canva-creator deliberately works through the calendar sequentially to avoid burning Canva quota. True? And what happens if it hits a limit anyway?**

True. The canva-creator skill in Anthropic's small-business plugin generates one calendar row at a time. The candidates (design options) within a row fire in parallel, but rows run sequentially with a 30-second gap, which the skill describes as its quota protection.

On the second quota error, it pauses and asks the owner how to proceed instead of looping on retries. When a single candidate fails, only that candidate is retried; the skill never regenerates the whole row.